**Dropped to the Free plan to save money, and now the public link to my Claude Code session is broken. Is it gone for good? It's posted in a few places and I'd hate to replace it.**

The link isn't lost. A **Public** link to a Claude Code session stops opening when the person who shared it moves to the Free plan, but it can come back. Upgrade to a Max, Ultra, or Pro plan at claude.ai/upgrade, and the same link opens again with no further step.

You don't have to share the session again or update the places where you posted the address. Avoid stopping and restarting sharing, since that changes a **Public** link.